A streaming-header fix in the Anthropic Ruby SDK once landed in the generated `stream_raw` and missed the hand-written `stream` beside it. The gem invites such misses: `create`, `stream`, `stream_raw` and `count_tokens` form a set of four, `resources/messages.rb` has a beta twin in `resources/beta/messages.rb`, and every platform client derives a base URL and attaches per-attempt auth itself, with Bedrock and Vertex adding request rewriting in `adapt_request`. The repository's CLAUDE.md therefore says a fix usually needs applying to each twin and favors shared code like `Helpers::Messages` or `AWSAuth`.